**Observing each tool call of a managed-agents session in TypeScript**

To see every tool call that a managed-agents session makes in a self-hosted environment, you need a loop that executes the pending call, posts its result, and then reports it to you. The Anthropic TypeScript SDK yields each such call as a `DispatchedToolCall` from a beta `SessionToolRunner`, which does for sessions what `client.beta.messages.toolRunner` does for messages. Heartbeats for the work item are not part of its job, since those come from the full self-hosted worker. The method that creates it is `client.beta.sessions.events.toolRunner(...)`.